A black screen paired with a console error such as `Cannot read properties of undefined (reading 'toString')` after a partly successful join points to the join payload. The Zoom plugin's `zoom-meeting-sdk-web-client-view` skill describes this symptom for Zoom Meeting SDK Web Client View, the full-page embedded Zoom meeting. Its advice is to clean up the optional fields first, so that none is passed as `undefined`, and only then hand the payload to `ZoomMtg.join()`.